**Do I have to go through sales to get a BAA for HIPAA-ready Claude API access?**

Only if your organization requires a negotiated BAA. Eligible organizations can turn on HIPAA readiness themselves in the Claude Console. An organization admin opens the Data privacy page at `platform.claude.com/data-controls/privacy`, reviews Anthropic's standard BAA and executes it there. If you can't open the page or don't see the option, ask an organization admin to enable HIPAA readiness for you. For a negotiated BAA, contact the Anthropic sales team at https://claude.com/contact-sales.